Does changing one substitution location on an existing vault credential reset the other? In Claude Managed Agents (beta), it does not. Take an environment variable credential with headers and bodies both enabled: after an update carrying `{"body": false}`, bodies stop receiving the secret and headers continue to receive it. There is no need to resend the field that should stay the same. This individual merging is how `injection_location` behaves on update, in contrast to its false-by-default rule on create.